# How to Rename a Managed Agents Session on Claude Platform on AWS

The Managed Agents Update Session operation (beta) changes a session's title with a single POST request. On Claude Platform on AWS, the curl call below is signed with AWS SigV4, meaning AWS Signature Version 4 request signing, and it sends no Bearer header with an Anthropic API key.

**Step 1. Gather the values.** The command reads `AWS_REGION`, `AWS_ACCESS_KEY_ID`, `AWS_SECRET_ACCESS_KEY`, `AWS_SESSION_TOKEN`, `ANTHROPIC_AWS_WORKSPACE_ID` and `SESSION_ID` from the shell.

**Step 2. Configure signing.** Pass `--aws-sigv4 "aws:amz:$AWS_REGION:aws-external-anthropic"` and supply the key pair through `--user`, with the access key ID and the secret access key joined by a colon. The last segment of the signing string, `aws-external-anthropic`, is the service name, and it matches the first part of the hostname.

**Step 3. Add the session token.** It travels in its own header, `x-amz-security-token`, next to the key pair.

**Step 4. Name the workspace.** The `anthropic-workspace-id` header carries the workspace ID.

**Step 5. Run the request.**

```bash
curl https://aws-external-anthropic.$AWS_REGION.api.aws/v1/sessions/$SESSION_ID \
    -H 'Content-Type: application/json' \
    -H 'anthropic-version: 2026-10-21' \
    -H 'anthropic-beta: managed-agents-2026-04-01' \
    --aws-sigv4 "aws:amz:$AWS_REGION:aws-external-anthropic" \
    --user "$AWS_ACCESS_KEY_ID:$AWS_SECRET_ACCESS_KEY" \
    -H "x-amz-security-token: $AWS_SESSION_TOKEN" \
    -H "anthropic-workspace-id: $ANTHROPIC_AWS_WORKSPACE_ID" \
    -d '{
          "title": "Order #1234 inquiry"
        }'
```

The `title` field accepts between 1 and 500 characters, so "Order #1234 inquiry" is well within range.